**A pairing session on async tools in a Python agent**

Mira and Devon maintain a Python agent on the Claude Messages API. Its custom `export_report` tool hands a job to another system and takes several minutes.

**Devon:** Users say the agent freezes during an export. I switched the client to `AsyncAnthropic` and decorated the tool with `@beta_async_tool`, and Claude still does nothing until the export ends.

**Mira:** Those are about async functions in our code. The API's async tools feature is unrelated to them. With ordinary results, Claude gets none of a turn's tool results until the slowest call returns.

**Devon:** So do I flag the tool as async in its definition?

**Mira:** The definition stays unchanged. A call becomes async through the way we answer it. We reply immediately with a running result:

```json
{ "type": "tool_result", "tool_use_id": "toolu_01", "content": "The export has started.", "status": "running" }
```

Later we send another `tool_result` for the same call with the outcome. We also have to declare the wait tool in `tools`:

```json
{ "type": "wait_20261101", "name": "wait" }
```

**Devon:** What do users gain?

**Mira:** During the export, Claude can use our other tools, tell the user what's happening, and answer the user's next message.

**Devon:** And who notices that the export is done?

**Mira:** We do. Our application runs the job, remembers which calls are still running, does the waiting, and sends each result when it's ready. When Claude calls `wait`, that call is ours to answer too.